**Questions scientists ask before starting AI Fluency for Scientists (beta)**

*How much time does it take?* About 3 hours, spread over 40 lessons of 2 to 7 minutes each. This Claude Academy course offers a structured way to work fluently with AI, and finishing it earns no completion badge.

*Do I need a background in AI?* No. It is designed for working life scientists at the bench, in computational roles or in clinical work, and most lessons are practical exercises in Claude.

*What should I do before sharing my work with an AI?* The course recommends first planning how you will collaborate with it and deciding what data you feel comfortable giving it.

*Why does it spend time on context?* Without knowledge of your research, methods and goals, AIs tend toward generic answers. The course shows how to supply that context and make it last from one session to the next.

*What does an exercise look like?* In one lesson you open claude.ai in three browser tabs and send the same prompt in separate chats, varying only your goal: learning more about how AI works, accelerating your work using AI, or improving the quality of your work using AI. You then compare the answers to see how goal framing changes what Claude produces.